The owner of a small private pay agency worries that staying reachable around the clock will wear out her schedulers and leave her no time to win new clients. Victor Hunt, CEO of Zingage, the Claude-powered AI agent platform for home-based care, spoke to this concern in Anthropic's case study of his company. In his view, "The people running these agencies can redirect their energy toward growing the business and improving care quality rather than putting out fires." He added: "Agencies can now run true 24/7 operations without burning out their teams." These are Hunt's claims about Zingage's customers. The reasoning rests on how the platform works: Zingage answers after-hours calls, finds qualified caregivers and writes shifts into the electronic medical record, so a manager does not have to wake up to do it.